**Q: A reviewer flagged our Zoom Cobrowse SDK Key showing up in the page's HTML. I told them it's meant to be public and only the secret has to stay hidden. Was I right?**

You were. The zoom-cobrowse-sdk skill in the partner-built Zoom plugin (`anthropics/knowledge-work-plugins`) classifies the SDK Key as public and safe on the client side. It is embedded in the CDN URL that loads the Zoom Cobrowse SDK, and it also serves as the `app_key` claim in the JWT. The SDK Secret is different. It is the private credential used to sign JWTs, it stays server-side only, and the skill flags as critical that it must never be exposed client-side. Confirm that the value the reviewer saw is the key and that the secret appears nowhere in browser code.